A support agent at a property-management software company gets a ticket: a landlord says they connected their Claude account. The agent opens the Claude Console's User profiles page and sees no link status and no way to disconnect anyone.

The likely cause is the agent's role. With linked billing in the Claude Platform OAuth beta, only members holding the Admin role see link statuses and the **Unlink** action on that page. An Admin colleague can look instead and will find one of three labels on the landlord's user profile.

**Linked** means the profile has an active connection, the record tying the landlord's Claude organization to it. **Unlinked** means a connection existed and has ended. **Not linked** marks a profile that was never linked.